Claude Opus 5.5 responds better in design work to a list of specific patterns to avoid than to a broad request, Anthropic says. A general instruction like "avoid a generic look" tends to swap one default style for another. Naming the unwanted styles works better, and Anthropic's examples are a cream background and pill-shaped buttons.